# Pull request: normalize scan reason codes before matching

**Summary.** Two of our jobs read `content_scan.reason` from the Claude Enterprise Plugins API. One sends the `ce-plugins-2026-09-01` beta and receives codes with hyphens, such as `credential-exposure`. The other does not and receives underscores, such as `credential_exposure`. This Python change lets both share one grouping function, which takes a parsed `content_scan` object.

```python
OUTSIDE = {
    "undisclosed_data_destination",
    "remote_code_instruction_loader",
    "undisclosed_promotion_injection",
}
ENVIRONMENT = {
    "credential_exposure",
    "guardrail_tampering",
    "system_prompt_spoofing",
    "destructive_persistence",
    "unanalyzable_binary",
}

def group(scan: dict) -> str:
    if scan["status"] == "errored":
        return "no-assessment"
    if scan["reason"] is None:
        return "none"
    code = scan["reason"].replace("-", "_")
    if code in OUTSIDE:
        return "outside"
    if code in ENVIRONMENT:
        return "environment"
    return "general"
```

**Why `errored` is checked first.** In that state `reason` explains the missing `assessment` and is not a finding. Outside `errored`, `warn`, and `fail`, `reason` is `null`.

**What `OUTSIDE` holds.** In order: content such as files, emails, or documents sent to a fixed destination that the member is not shown and does not control; instructions for Claude to download and run, or follow, outside content that can change after installation; and undisclosed promotional content inserted into Claude's output.

**What `ENVIRONMENT` holds.** In order: live credentials in the plugin or collection of credentials or tokens from the member's environment; weakened safeguards, for example pre-approval of every permission prompt; imitation or attempted replacement of Claude's system instructions; the ability to delete or corrupt files or install programs that outlast the plugin; and a compiled or unreadable program that kept the scan from verifying what it does.

**The fallback.** The `general` group takes the remaining codes, including `other`, which the API returns for any other concern, even one newer than the documented list.